**Comparing /miro-code-spec and /miro-code-review in the Miro Plugin**

The Miro plugin in the Claude plugin marketplace connects Claude Code directly to Miro boards, offering what its listing calls secure access. Through it, Claude can read board context, make new boards, generate tables, docs and diagrams, and convert designs into code. It includes six custom skills: /miro-browse, /miro-diagram, /miro-doc, /miro-table, /miro-code-spec and /miro-code-review. The last two are meant for development workflows, and they move information in opposite directions.

| | /miro-code-spec | /miro-code-review |
|---|---|---|
| Starts from | Content on a Miro board | Any pull request (PR) |
| Produces | Spec files | A visual code review |
| Where the result goes | Local files | A Miro board |

With /miro-code-spec, material leaves the board. The skill extracts board content and writes it into local spec files, which serve planning and implementation.

With /miro-code-review, material arrives on the board. The skill takes a pull request and lays out a visual review made of a file-changes table, architecture diagrams and summary docs. That review is linked back from the PR, so someone looking at the pull request has a path to the board.

A developer who has a design on a board and wants specs to plan from would use the first skill, and a developer who has a pull request to examine would use the second.